**How to build the EBITDA bridge with the value-creation-plan skill**

An EBITDA bridge is the walk from a company's current EBITDA to its target EBITDA. The `value-creation-plan` skill in the private-equity plugin of Anthropic's anthropics/financial-services repository supplies this five-year template:

| Lever | Year 1 | Year 2 | Year 3 | Year 4 | Year 5 |
|---|---|---|---|---|---|
| Base EBITDA | | | | | |
| Organic revenue growth | | | | | |
| Pricing | | | | | |
| Add-on M&A | | | | | |
| COGS savings | | | | | |
| OpEx optimization | | | | | |
| Technology investment | | | | | |
| **Pro Forma EBITDA** | | | | | |
| **Margin** | | | | | |

1. **Document each revenue growth lever.** The skill has Claude record five things: current state and target state, revenue impact in dollars, timeline to impact, investment required, and a confidence level of high, medium or low.
2. **Work through the five margin expansion levers.** Pricing optimization covers price increases, mix shift and bundling. Reducing COGS (cost of goods sold) draws on procurement savings, supplier consolidation and automation. Optimizing OpEx (operating expense) involves overhead reduction, shared services and offshoring. Technology investment means automation, systems integration and data analytics, and scale leverage is fixed cost leverage as revenue grows.
3. **Fill the rows** from base EBITDA down to pro forma EBITDA and margin for Years 1 to 5.
4. **Pressure-test the assumptions** with operating partners or industry experts, which the skill says should always be done.
5. **Involve management.** The skill calls their buy-in critical and says to co-develop the plan, not impose it.
6. **Track P&L impact by initiative**, not just top-line EBITDA, because that is how the team learns what is working.